**Accepted and rejected wording in Clinical Trial Forecast reports**

The clinical-trial-forecast skill, published in Anthropic's anthropics/life-sciences repository, writes cited reports on a trial's probability of success. Its report style guide separates acceptable prose from machine-like prose along several lines.

| Topic | The guide asks for | The guide rejects |
|---|---|---|
| Provenance | Words, such as "our estimate" or "reported in the trial's primary paper" | The tags `[derived: …]`, `[estimate]` and `[reported: …]` |
| Errors | A fix or a deletion in the verification pass | Self-audit lines such as "Verified: …" |
| Links between ideas | Words | Arrows or slashes doing the work of words |
| Voice | A named actor, as in "the sponsor registered" or "we estimate" | Nominalisations where a verb would serve |
| Emphasis | One idea per sentence | "notably", "critically", "importantly" and rhetorical questions |
| Vocabulary | Standard terms such as Phase 2 dose-ranging study, pivotal trial, estimand and ITT | Invented labels such as "decision trial" or "go bar" |
| Abbreviations | One definition, in place, at first use | A glossary |

Brackets are not banned outright. Citations stay in short bracket forms, namely [NCT…], [PMID …], [DOI …], [URL …], [guidance: …] and [registry: …]. The renderer converts these into numbered footnotes, and full details go in an appendix.

The vocabulary rows reflect the reader. Reports address the audience that the request names, which by default means drug-development decision makers and clinical-development specialists. They receive orientation instead of a primer, so terms like estimand and non-responder imputation go unexplained.

Risks have a test of their own under the guide: the reader must be able to say in one sentence what would go wrong in the trial.